When a podcast show-notes generator first shipped on the Claude API, the scores from its automated marker lined up with the producer's opinion. Half a year on, she reads a batch of top-rated notes and dislikes many of them. Her developer had assumed that the marker was a one-time setup.

That marker is the eval's judge, the part that scores each output against a rubric, and a judge can drift over time. Maintaining a Claude API eval as a living suite includes re-calibrating the judge when that happens, alongside turning new production failure modes into cases and hardening saturated items. A related practice is to periodically have a strong model read the cases, the rubric and a few graded transcripts, and ask it where a reasonable person would disagree with the label.